**Claude Mythos 5.1 and its relationship to Claude Fable 5.1**

Claude Mythos 5.1 is the same model as Claude Fable 5.1, offered under a different name and with different access rules. Anthropic released it on September 1, 2026, and only organizations verified through one of Anthropic's verification programs can use it. The Cyber Verification Program is one such program. An organization that wants access applies to whichever program covers its use case.

The two names carry identical specifications and identical prices. Claude Mythos 5.1 has a context window of 1M tokens and produces up to 128K output tokens on the synchronous Messages API. It takes text and images as input and returns text. Base pricing is $10 per million input tokens and $50 per million output tokens, and those figures apply to Claude Fable 5.1 as well.

The pairing extends to the safety documentation. One system card covers both Claude Fable 5.1 and Claude Mythos 5.1, and it describes the safety evaluations and the deployment decisions for the two models. A reader who wants that material for Claude Mythos 5.1 opens the joint card at https://www.anthropic.com/claude-fable-5-1-mythos-5-1-system-card, which is the same document that a Claude Fable 5.1 user would read.

On the Claude API, the model ID for Claude Mythos 5.1 is `claude-mythos-5-1`. It is no longer the newest model in its line, since Claude Mythos 5.2 is the current Mythos model.